Claude Opus 4.6 (`claude-opus-4-6`) costs more per token than Claude Opus 5.6, with one caveat for cost estimates: the same text can take more tokens on the newer model. Messages API requests also need edits. Among other changes, Claude Opus 5.6 keeps thinking on at all times, and it rejects both thinking budgets and sampling parameters, meaning `temperature`, `top_p` and `top_k`.